**Cutting a legal text into fixed-length slices before calling Claude**

A 50,000-character contract becomes three pieces in Anthropic's Python meta-summarization example: two of 20,000 characters and a last one of 10,000. No tokenizer is involved, since the loop steps through string positions and cuts a slice at each step:

```python
[text[i : i + chunk_size] for i in range(0, len(text), chunk_size)]
```

Claude then summarizes each slice separately before the results are combined. This expression is the body of the `chunk_text` helper, whose default `chunk_size` is 20000.